**Q: Our product's site has separate hosts for help, blog and status, all under one domain. Must I enumerate each in the allowlist for self-hosted Claude Managed Agents?**

One entry is enough. A domain listed in `web_tools.allowed_domains` brings its subdomains along, so `example.org` also permits `help.example.org`, `blog.example.org` and `status.example.org`.

The setting is server-wide: all agents on the server are limited to the listed domains and their subdomains. It doesn't hold back search queries, though. Whatever the list contains, each query still goes to the search service that your inference provider uses. Adding the setting turns on `web_search` and `web_fetch` as well, and the change must be applied.